A reporting specialist at a hotel group files a bug because several rows have a blank readable name, though none of them are skills that individual members made for themselves.

Those blanks are expected in the Claude API's Get Skill Usage response (`GET /v1/organizations/analytics/skills`), available on a Claude Enterprise plan with a `read:analytics` API key. Besides members' own skills, `skill_display_name` is null in four cases. Anthropic-provided plugin skills are not resolved. An organization skill or plugin whose name can no longer be found, such as one since deleted, has no name to show. A row whose `skill_name` is already a display name leaves the field null. Finally, display-name resolution may not be enabled for the organization.

He should check `skill_name` first, since it may already be readable, and have the report print it whenever `skill_display_name` is null.